# `API provider` in `/status` and the Code Mode gateway reason

`API provider` is the `/status` field to read when you have an Enterprise Admin Console sign-in and Claude Code says Code Mode `isn't offered yet through a gateway or proxy`. Code Mode is the experimental feature in which Claude makes tool calls from JavaScript. If the field shows a provider that Code Mode's requirements rule out, such as `Microsoft Foundry` or `Amazon Bedrock (Mantle)`, turn off Code Mode to stop seeing the line. For other providers, use the usual gateway fix: connect directly without the gateway, or turn off Code Mode if the gateway must stay.